The Update a Credential endpoint of the Claude API (beta, `POST /v1/vaults/{vault_id}/credentials/{credential_id}`) accepts three body parameters, and all three are optional. `auth` carries new authentication settings for the vault credential. `display_name` carries an updated human-readable name of 1 to 255 characters. `metadata` carries a patch to the credential's metadata, a map keyed by strings. A body that only renames the credential looks like this:

```json
{
  "display_name": "Example credential"
}
```